One step in setting up the Enterprise Frontier Safeguards beta on Claude Platform on AWS can be skipped, yet can never be reversed once taken. It disables some features and may switch on for good the record of Anthropic personnel access called Access Transparency. That step is attaching a customer-managed key, and no other planned step is optional.